# Memo: Adding Microsoft Foundry as a Second Platform for Our Agent Skills

**Situation.** Our reporting service calls Agent Skills on the Claude API. Skills are folders of instructions, scripts and resources that extend Claude, and we use both Anthropic's pre-built ones and one that we uploaded. This memo covers what to consider before running the service on Microsoft Foundry too.

**Availability.** Agent Skills have stable status on four platforms: the Claude API, Claude Platform on AWS, Claude Models on Google Cloud (Anthropic managed) and Microsoft Foundry. Foundry comes with two conditions.

1. Skills work only on Hosted on Anthropic deployments, so our Foundry deployment must be of that kind.
2. The skill version download endpoint, `GET /v1/skills/{skill_id}/versions/{version}/content`, is not supported there. Any job of ours that calls it cannot be pointed at Foundry.

**Prerequisites.** Skills need two things: credentials, for the Claude API or for a cloud platform that offers Skills, and the code execution tool in the request's `tools` array. We already send the tool, so the open item is credentials for Foundry.

**Request building.** One builder handles both of our Skill types. Pre-built and custom Skills both require code execution, and they share the `container` structure and the execution environment. They differ only in origin and in how they are managed.

**Our custom Skill.** It is referenced with `type` set to `custom` and a generated ID in the style of `skill_01AbCdEfGhIjKlMnOpQrStUv`. Custom Skills are uploaded and managed through the Skills API and are private to a workspace, so we should confirm which ID applies in the workspace that the service uses.